**What comes back when Claude analyzes an image**

Claude's analysis of a picture arrives as a text block. To get it, a server builds a user message that combines an image block (the picture) with a text block (the request) and sends that message through the Claude API. A developer who has handled text-only conversations already knows this pattern, because the image message flow follows the same exchange.